**Encryption keys** is the place in the Claude Console where a customer-managed key gets registered with Anthropic for Enterprise Frontier Safeguards (EFS), a beta feature, on Claude Platform on AWS. The key itself is created beforehand in AWS KMS, in the same region as the workspace. Order matters: the sample key policy for customer-managed keys needs the workspace's compartment ID, so the workspace has to exist before the key is set up.